`resource` and `base_url` are mutually exclusive parameters of the Anthropic SDK's client for Claude in Microsoft Foundry. Provide one of them, not both. Given `resource`, the name of your Foundry resource, the SDK constructs the URL as `https://{resource}.services.ai.azure.com/anthropic/`. Given `base_url`, you supply the full base URL directly. This Python client uses `resource`:

```python
import os
from anthropic import AnthropicFoundry

client = AnthropicFoundry(
    api_key=os.environ.get("ANTHROPIC_FOUNDRY_API_KEY"),
    resource="example-resource",
)
```